Fresh from the primary owner, an audit credential arrives for a developer at a shipping line whose freight and cruise divisions are linked Claude Enterprise organizations under one parent organization. The key was created in the freight organization, and the security sweep returns nothing about cruise.

This matches how the `read:org_audit` scope works on an Enterprise Admin API key. A new key with this read-only audit scope reaches only the organization it was created in, so it will not report on the cruise division.

A `read:org_audit` key that does reach all linked organizations behaves differently, and unevenly across two APIs. It can read the Compliance API of every linked organization. It can read the Plugins API only of those linked organizations that have access to that API. A sweep built on such a key should expect that plugin data may be unavailable for some divisions.